A browser or a simple script may not be a practical place to sign requests with AWS SigV4. Claude Platform on AWS covers these cases with a temporary credential that takes two steps to use. First, the per-language token-generator package mints the credential. Second, the value goes into the client's `api_key` argument. This credential is called a short-term API key.